A developer who has pinned a request to US inference has settled where the Claude model computes its answer, and nothing more. Where data is kept at rest, and where endpoint work such as code execution happens, is decided by a second control that operates independently at the workspace level. Claude Platform calls that second control workspace geo, and it calls the per-request one inference geo, set with `inference_geo`. Together the two make up data residency.